**Q: Claude API: fetch one service account's membership in a workspace. Path and auth?**

Use Get Service Account Workspace Member, which takes two path parameters, the workspace ID and then the service account ID:

```
GET /v1/organizations/workspaces/{workspace_id}/service_accounts/{service_account_id}
```

For authentication, the endpoint requires an OAuth access token with the `org:admin` scope. That token comes from the command `ant auth login --scope org:admin` or from a workload identity federation rule. An Admin API key is not accepted here. The path differs from that of List Service Account Workspace Members only in the trailing `{service_account_id}` segment.